A skeptical engineering manager has seen AI tools struggle on open-ended projects. He asks why translating an entire codebase should go any better.

Anthropic's code migration guide of July 16, 2026, writing about Claude Fable 5 and Claude Opus 4.8, gives several reasons. The work is parallel: it spreads across thousands of independent units such as files and crates, so agents can run at the same time instead of waiting on one another. The context is clear, because the old code serves as a spec. Many large codebases also bring a built-in referee, a test suite that offers objective verification, which lets a model work against a ground truth for days without a human judging quality. And the queue writes itself, since each compiler or test failure becomes the next item for an agent to fix.